**Troubleshooting: the FastMCP import fails in an MCP Python server**

*Symptom.* A Model Context Protocol (MCP) server written in Python fails at its first import:

```python
from mcp.server.fastmcp import FastMCP

mcp = FastMCP("DocumentMCP", log_level="ERROR")
```

*Likely cause.* Version 2 of the MCP Python SDK is installed. That version renamed `FastMCP` to `MCPServer`, so the import above fails on it. The code is correct for version 1, where a single line after the import creates the server. The first argument, `"DocumentMCP"`, is the server's name, and `log_level="ERROR"` sets its log level.

*Fix for your own project.* If you want to keep using `FastMCP`, install the SDK with a specifier that stays below version 2:

```
"mcp[cli]<2"
```

*Fix for the course project.* Claude Academy's course "Introduction to Model Context Protocol" provides a starter project, cli_project.zip. It is a command-line chatbot made of an MCP client and an MCP server, with the server in `mcp_server.py`. The project is built on version 1 of the SDK, and its own setup installs that version for you. If the import fails there, follow the setup instructions in the project's README and install the dependencies with uv, which is recommended, or with pip. The setup also asks you to add your Anthropic API key to the `.env` file.

*How to tell which case applies.* The version 1 specifier matters when you set up a project yourself, for example when you copy the course's server code into a new folder with its own dependencies.